**Deployment considerations for Claude legal summarization**

The deployment stage of a legal summarization system built on the Claude API comes with three considerations. Liability is the first, because errors in summaries could expose the organization or its clients, which calls for disclaimers and review by legal professionals. Document diversity is the second, since the extraction pipeline must convert every file format expected as input. Parallelization is the third: sending API calls to Claude concurrently lets large collections finish in a reasonable timeframe, and Anthropic's rate limits determine how many calls can run in parallel.